**Postmortem: recipe blurbs published under the wrong dishes**

*What happened.* A cooking site generated short blurbs for its recipes with the Claude Message Batches API and the Anthropic C# SDK. After one run, the lentil soup page showed a blurb about lemon tart.

*Cause.* The job counted results as they arrived and assigned the first result to the first recipe, the second to the second, and so on. `ResultsStreaming`, the SDK method that reads batch output, can yield results in any order, so a result's position says nothing about which request it answers.

*What was already available.* Each request in the batch had two parts: `Params`, carrying `Model = "claude-opus-5-6"`, `MaxTokens = 1024` and `Messages`, and `CustomID`, a string label. The job had set labels such as `"lentil-soup"` at submission and never read them back. Every streamed item exposes the label of its request as `item.CustomID`.

*A fix that was proposed and dropped.* One engineer suggested calling a `Results` method instead. The C# SDK has no `Results` method on `client.Messages.Batches`; batch output is read through `ResultsStreaming` with `await foreach`.

*The fix that shipped.* The counter was removed, and each piece of text now travels with its label:

```csharp
await foreach (var item in client.Messages.Batches.ResultsStreaming(batch.ID))
{
    if (item.Result.TryPickSucceeded(out var ok))
    {
        foreach (var text in ok.Message.Content.Select(b => b.Value).OfType<TextBlock>())
        {
            Console.WriteLine($"{item.CustomID}: {text.Text}");
        }
    }
}
```

Here `.Select(b => b.Value)` unwraps each content block of `ok.Message.Content`, `.OfType<TextBlock>()` keeps the text blocks, and `.Text` gives the blurb. Both operators come from `System.Linq`.